# Worked example: which repository sandbox settings survive a managed policy

A developer clones a repository on a computer running Claude Code v2.1.285 or later. The organization's managed settings set `sandbox.enabled` to `true` and `sandbox.allowUnsandboxedCommands` to `false`, which makes Claude Code ignore some repository entries that loosen Bash sandboxing, the operating-system limits on Claude's shell commands. The policy also denies `~/.ssh` and leaves `autoAllowBashIfSandboxed` unset. The developer's user settings have `failIfUnavailable` set to `true`.

The repository's `.claude/settings.json` contains these sandbox entries:

| Repository entry | Outcome | Reason |
| - | - | - |
| `allowLocalBinding` is `true` | Ignored | A `true` value is dropped for this key, `allowAllUnixSockets`, `enableWeakerNestedSandbox` and `enableWeakerNetworkIsolation` |
| `failIfUnavailable` is `false` | Ignored | A `false` value for `failIfUnavailable` or `enabled` is dropped when that key is `true` in user settings |
| `allowRead` for `~/.ssh/config` | Ignored | The path is under a path denied in managed settings; denials from `--settings` or user settings count too |
| `allowRead` for `/opt/*/docs` | Ignored | The path has a wildcard other than a trailing `/**` |
| `allowRead` for a network path | Ignored | Network paths are dropped |
| A deny entry | Applied | Repository deny entries still apply |
| `autoAllowBashIfSandboxed` is `true` | Applied | The repository's value still applies |

Two follow-ups fall to the administrator. The last row turns on auto-allow, which approves most sandboxed Bash commands with no prompt, so controlling it means setting `autoAllowBashIfSandboxed` in the policy. For any ignored row that the project needs, the entry belongs in managed settings instead. The developer might have seen no notice that five entries were ignored.